**Okta is not a platform-native provider**

Okta places no token inside a workload's runtime. The platform-native providers for Workload Identity Federation (AWS, Google Cloud and Kubernetes) make one available there through a projected file or a local metadata endpoint, and Okta offers neither. A workload that uses Okta to reach the Claude API has two jobs instead: call Okta's token endpoint to obtain a signed JSON Web Token (JWT), then pass that JWT to the Anthropic SDK as the identity token.